Markdown (.md) files are the predominant artifact for the early stages in Anthropic's AI-native SDLC playbook. An artifact, in this version of the software development lifecycle (SDLC), is what a stage commits to version control for the next stage to read. The playbook's reason for .md files is that a product owner and an agent can both read and act on the same file. From the Build stage onward, the artifact is code and its records.